**Chat deletion at the end of a retention period (Claude Enterprise)**

The custom retention period for chats on a Claude Enterprise plan determines when conversations are removed. Once chats reach the end of that period, all of them are deleted, including chats within projects, along with any artifacts within those chats. The deletion is permanent and cannot be reversed. Custom periods set for projects supersede the custom periods set for chats.